# Mock interview: thinking, effort and model choice on the Claude API

**Interviewer:** Timing shows that thinking makes up most of the output in a Claude API application. What do you reach for?

**Candidate:** Lower effort. Where turns differ in difficulty I can set it per message, so an easy turn and a hard turn don't need the same level. It is a direct trade of capability for time, so I check the typical wait and also the slow tail, meaning the few slowest tasks.

**Interviewer:** And if that isn't enough?

**Candidate:** Turning thinking off entirely is the steepest version of that trade. Reducing thinking also appears in a second place. If the complaint is silence before the first visible output, no thinking up front is a lever for that.

**Interviewer:** Why not move everything to a faster model?

**Candidate:** A faster model doesn't automatically make the task faster, and the move is a migration. If I suspect the model is larger than the task needs, I sweep model and effort together on the project's eval, testing combinations of the two.

**Interviewer:** Can effort vary inside a single agent system?

**Candidate:** Yes. Besides the per-message setting, subagents that run side by side can each have their own model and effort.

**Interviewer:** Suppose the time is in long visible output, not thinking. Fast mode?

**Candidate:** Not first. Fast mode gives faster output and costs more. I begin by shortening what gets written: an output shape, structured outputs, and no commentary between tool calls. Fast mode or a model change follows once that is done.